Node 18 and later versions are supported by the React projects that Claude sets up with the command below, because the Vite version is detected automatically and then pinned.

```bash
bash scripts/init-artifact.sh <project-name>
```

The script doing that detection and pinning is `init-artifact.sh`, the first step of web-artifacts-builder, Anthropic's skill for multi-component claude.ai artifacts in the anthropics/skills GitHub repository.